**Delete a Memory (Amazon Bedrock beta API)**

Delete a Memory removes a memory from a memory store in the Memories (Amazon Bedrock) beta API. Of the five memory operations in that API reference, it is the one that uses the DELETE method. The path names the store with `{memory_store_id}` and the memory to delete with `{memory_id}`.

```
DELETE /anthropic/v1/memory_stores/{memory_store_id}/memories/{memory_id}
```